**If I stick to Anthropic's official marketplace, can I skip reviewing Claude Code plugins before installing them?**

No, review them anyway. Claude Code sorts plugin marketplaces into official, community, and third-party tiers by name, but the same warning covers all three: a plugin you install can run code with your user privileges.

That matters because plugins can include hooks, which are commands Claude Code runs at points in its lifecycle such as after every edit, and MCP servers, which run alongside each session where the plugin is enabled. Whatever a plugin runs, it runs as you. Look over a plugin before you install it, whether it comes from `claude-plugins-official`, `claude-community`, or a colleague's catalog.